Fetching call history by its ID from the Zoom Auto Dialer API takes the plural path `GET /dialer/call-histories/{callHistoryId}`, whose operation ID is `GetCallDetailsbyCallID`. Fetching call history without an ID takes the singular path `GET /dialer/call-history`, with the operation ID `GetCallHistory`. Their summaries are Get Call History by ID and Get Call History respectively, and the Zoom plugin for Claude lists them as the only two operations under the Call History & Reporting tag.